**Q: I've got a little research agent written with the Claude Agent SDK, and honestly I just want to hand my coworkers a link. It'll sit unused most of the day and I really don't want to babysit servers. What fits?**

That describes Modal, a managed serverless host. The Claude Cookbook's guide to hosting a Python Claude Agent SDK agent (May 22, 2026) makes Modal tier 2, between Docker on a single machine and Kubernetes on your own cluster. Choose it when you want a URL and scale-to-zero without managing infrastructure. Modal starts containers when work arrives and manages their lifecycle. Your agent code, container image and HTTP interface are the same ones used in the Docker tier.